**PowerShell tool in Claude Code: Windows only?**

No. Claude Code 2.1.111 described the PowerShell tool as progressively rolling out on Windows, where users could opt in or out with the `CLAUDE_CODE_USE_POWERSHELL_TOOL` environment variable. Linux and macOS users could turn it on as well, by setting the same variable:

```bash
CLAUDE_CODE_USE_POWERSHELL_TOOL=1
```

On Linux and macOS there is one requirement: `pwsh` has to be on your PATH. The difference at that release was that Windows had a gradual rollout, while the other two platforms enabled the tool explicitly.